A customer who reads a root cause with a stated confidence and a plan to verify it is being told the truth about where the investigation stands. To deliver that, the 8D's D4 entry shows the top candidate along with its rank and the evidence against it, admits when it is not clearly in front, and identifies the deciding test. The root-cause-capa skill of the Claude for Manufacturing plugin requires this rather than a single confident D4.